**What stops the Compliance API from deleting a new-experience project**

More than 5,000 sessions in a project is enough to block its deletion through the Claude Compliance API, if the project is in the new projects experience. A chat connected to the owner's computer has the same effect. So does a session beyond the endpoint's reach, for instance a thread linked to the owner's computer, or a thread session owned or started by a different user. In each case `DELETE /v1/compliance/apps/projects/{project_id}` responds with 409:

```text
The "chan_01Hq7ZkXw3Tn5vB8mRc2LdPy" project was not deleted as it has sessions attached to it that this API cannot delete.
```